The **Test users** list of a Linked billing app (Claude Platform OAuth, beta) names who can link before the app is live. To add people:

1. Open the app from the OAuth apps page in the Claude Console.
2. On the **Settings** tab, find the list under **Who can link**.
3. Enter the email address of a test user's Claude account and click **Add**, repeating for each person.
4. Click **Save changes**.